A detection engineer knows her rules only catch what someone thought to write down. She wonders whether an AI system could go looking for trouble before any alert fires.

Anthropic described this as a future direction for CLUE (Claude Looks Up Evidence), its internal detection and response platform. When Anthropic wrote about it, CLUE was reactive: an event fired and Claude investigated. Anthropic said the architecture supports something more ambitious, which it called continuous exploration. Instead of waiting for detection rules to trigger, Claude agents could actively hunt for suspicious patterns. Two kinds were named: anomalies that match no rule the team has written, and behaviors that look normal individually but unusual in aggregate. Anthropic presented proactive hunting as something the agents could do, not as a feature already running.